**Parentheticals after case cites: does brief-section-drafter keep them or cut them?**

It depends on whether each one adds something. A parenthetical is the short note in parentheses that follows a citation. The `brief-section-drafter` skill, in the litigation-legal plugin of Anthropic's claude-for-legal repository, sets this standard for argument sections: "Parentheticals earn their space. If a parenthetical doesn't add something the cite alone doesn't, cut it."

Claude is thus told to compare each parenthetical with its bare citation. One that tells the reader something further can stay. One that conveys nothing beyond what the citation already conveys should be removed from the draft.